Deprecated, as SEP-2596 (created 2026-04-17) defines it for the Model Context Protocol (MCP), is the state of a feature that remains in the specification but is scheduled for removal. A migration path is documented for it. The expectation depends on the implementation: new implementations SHOULD NOT adopt the feature, and existing implementations SHOULD migrate before the earliest removal date.